Claude Platform on AWS offers data residency, the `inference_geo` control over where inference runs, in both the Messages API and Managed Agents. The supported models are Claude Fable 5.2, 5.1 and 5; Claude Opus 5.6, 5.5, 5, 4.8, 4.7 and 4.6; Claude Sonnet 5.6, 5.5, 5 and 4.6; and Claude Haiku 5.5. That list contains no Claude Mythos model.